`Fallbacks = new Default()` enables server-side refusal fallback in the Anthropic C# SDK, which lets another model re-serve certain declined requests. It corresponds to the API's `"default"` form and goes on the beta messages call (`client.Beta.Messages`) along with a beta flag:

```csharp
Fallbacks = new Default(),
Betas = ["server-side-fallback-2026-07-01"],
```

Including both lines is the recommended default in code for `claude-fable-5-2`, `claude-fable-5-1`, `claude-opus-5-6`, `claude-opus-5-5`, `claude-opus-5`, `claude-sonnet-5-6` and `claude-sonnet-5-5`. The feature is documented only for the Claude API and Claude Models on Google Cloud (Anthropic managed).